**The flaw is in the library, not in any one product name**

A vulnerability analyst at a bank learns that one version of a development kit has a flaw. Staff run dozens of AI tool connectors, and none of their names says which kit they were built with. He starts opening repositories one by one and expects days of work.

The connectors are local Model Context Protocol (MCP) servers, and the record he needs is an SBOM, a software bill of materials listing the components a server is built from. SBOMs let an organization answer "which of our machines run something built on the affected SDK version" in minutes instead of days.

The SBOMs should be in hand beforehand, so an SBOM belongs among the criteria a new server must meet to join the organization's allowlist. He uses them together with the inventory of MCP client configurations, which shows who runs each server and at which version.